`unknown_error` on an existing session, after you roll self-hosted Claude Managed Agents back to 0.16.x or earlier, means that the session has ended and can't continue. These older releases can't always continue a session that the newer release served. When a session fails after such a rollback, start a new one. A session that instead shows `model_request_failed_error` on every turn can continue after your next upgrade.